# How to send progress updates from a tool with the MCP Python SDK

A progress update (formally, a progress notification) is a short message in which an MCP tool tells the client how much of its job is finished. Claude Code ends a tool call that goes too long without one. Adding updates to a Python tool takes three edits.

**1. Make the function asynchronous.** Write `async def` where the function had `def`. This is what allows the tool to send updates while the function is still running.

**2. Accept a `Context`.** Import `Context` and add the parameter `ctx: Context`, which is the tool's means of sending updates. The name `ctx` is your choice, but the type has to be `Context`. The SDK supplies the value, so Claude never has to pass it.

**3. Report after each piece of work.** Call `await ctx.report_progress(...)` with a number that says how much is done so far. A file-copying tool could send 1 after the first file and 2 after the second. Integers and decimals are both accepted, on the condition that the number rises with every call.

The tool below installs a software version on 12 meeting-room tablets and includes all three edits. Here `mcp` is your server object and `install` is your own function.

```python
from mcp.server.mcpserver import Context

@mcp.tool()
async def install_on_tablets(version: str, ctx: Context) -> str:
    """Install a software version on all 12 tablets."""
    for tablet in range(1, 13):  # tablets 1 to 12
        await install(version, tablet)  # takes about a minute
        await ctx.report_progress(tablet)  # send a progress update
    return "All 12 tablets have the new version."
```

Each pass through the loop finishes one tablet and then reports its number, so the updates count upward from 1 to 12 before the function returns its result.